**Reading an ID only from the expected result shape**

To download what an Agent Skill produced, a Python program first needs the file's ID from the Claude Messages API `response`, and it gets there by confirming the shape of the data at two levels. It checks the outer content block, then the content nested in that block, and only then iterates over the outputs.

```python
file_id = None
for block in response.content:
    if block.type == "bash_code_execution_tool_result":
        if block.content.type == "bash_code_execution_result":
            for output in block.content.content:
                file_id = output.file_id
```

The parsing is written for current versions of the code execution tool, and the value it ends on is `output.file_id`.